**I've been running Linux for years and my machine doesn't use snap, pacman or dnf. Does that mean a package manager is my only option and I'm stuck without the Lua server for Claude Code's lua-lsp plugin?**

You aren't limited to package managers. Alongside Homebrew for macOS and the snap, pacman and dnf commands for Linux, the README for lua-lsp, Anthropic's Lua language server plugin for Claude Code, describes a manual installation. It says to download pre-built binaries of the Lua language server from the releases page at https://github.com/LuaLS/lua-language-server/releases. That page belongs to the LuaLS/lua-language-server repository on GitHub, separate from anthropics/claude-plugins-official, where the plugin itself lives.